**Adding files by typing @, and bringing browser cookies along**

A school district's IT coordinator has two requests about Claude Desktop. Staff want to add files by typing @, and they would like the built-in browser to import cookies from the browser they already use.

Claude Desktop v20.12914.0 (2026-12-31) added a boolean managed key for each. `mcpFileMentionsEnabled` lets members add files with @. `builtinBrowserDataImportEnabled` controls importing cookies from other browsers. Those are the MDM names, used for plist or registry deployment.

The district uses bootstrap remote configuration, where the JSON paths are `mcp.fileMentionsEnabled` and `builtinBrowser.dataImportEnabled`:

```json
{
  "mcp": {
    "fileMentionsEnabled": true
  },
  "builtinBrowser": {
    "dataImportEnabled": true
  }
}
```

The same JSON shape works for a local configuration file. Each key is separate, so the coordinator can grant one request without the other.